Session length decided whether managing context saved money in Anthropic's triage-agent tests, which used an earlier Claude model that lacks preserved thinking. Over 20 issues there was little or no gain, and cost rose 73% when stale tool results were cleared with context editing. The longer variant, at 2.6 times the tokens, got 39% cheaper when application code replaced search results above 2,000 characters with one-line extracts at task boundaries, a technique called the prune. Compaction cut that long run by 32%, while context editing left its cost unchanged.